**Q: I've already got each `SKILL.md` open at startup to read the frontmatter. Should I cache the instructions too, or go back to disk when the skill is actually used?**

An Agent Skills client can do either. The body is the markdown content after the frontmatter, and the trade-off looks like this:

- **Store it at discovery time.** Activation is faster.
- **Read it at activation time** from `location`, the absolute path to the `SKILL.md` file. This uses less memory in aggregate and picks up changes made to skill files between activations.

So if a user edits a skill between two activations, reading from `location` gives the model the updated text. If activation speed matters more to your agent, keep the body in the skill record.